# Keyless Console sign-in in Claude Code

From v2.1.242 onward, Claude Code can authenticate a Claude Console account without an API key being created. This works even where the organization doesn't permit developers to create keys. The user unsets `ANTHROPIC_API_KEY`, selects the Anthropic Console account at the `/login` prompt, and is asked which of two routes to take.

Both routes complete the Console sign-in in the browser. They differ in what Claude Code stores afterwards:

| Route | Label | Stored result |
|---|---|---|
| **Sign in with your Console account** | `(recommended)` | The OAuth token, saved as an Anthropic profile; no API key |
| **Create an API key** | `(legacy)` | A new Console API key, kept with the user's other credentials |

An organization can turn off sign-ins without an API key, and its developers must then take the **Create an API key** route.

**Where the token goes.** The keyless route writes the profile named by the `ANTHROPIC_PROFILE` environment variable, or the active profile, or the profile called `default`. When that target is a federation profile, Claude Code refuses the sign-in and leaves the profile intact.

**How long it lasts.** Claude Code refreshes the profile's OAuth token automatically for as long as the sign-in itself lasts. Once the sign-in ends, requests fail with an expired profile login error, and they keep failing until the user signs in again.

**How it behaves.** The result is an ordinary Anthropic profile. The general profile rules govern where it ranks against other credentials, it produces a `Profile` row in `/status`, and it is treated like any other profile for features that need a claude.ai login.